Every session ID you try gives the same 404, and so does the call that lists sessions run on users' machines (local sessions). In the Claude Compliance API, that pattern fits endpoints that are unavailable to the parent organization as a whole, which says nothing about any single session. Customer-side keys, scopes, and settings have no effect on it, although it may be temporary. The message for this state is `Local sessions are not available.`